**Scaling out sessions that all use one team memory store**

Several self-hosted Claude Managed Agents sessions that attach the same memory store can't run side by side directly on one host. Each would need the identical directory under `/mnt/memory/`, and `EnvironmentWorker` (Python, TypeScript or Go SDK) refuses a work item whose store path already exists. The fix is isolation: give every session its own sandbox, such as a new container launched per work item. That arrangement, the sandbox-per-session pattern, meets the rule automatically.